A board-game rules assistant sends the same long rulebook with every question and has Claude Platform reuse that repeated text between calls. The team keeps development and production in separate project areas. While planning a second deployment through a cloud provider, Ines writes in the design note that saved text always stays within its own area.

Her sentence needs a condition. Those project areas are workspaces, and the reused text lives in prompt caches. On the Claude API, prompt caches are isolated by workspace, so development and production each have their own, and a cache built in one does not serve the other. On cloud platforms, this isolation by workspace applies to only some of them. Ines can state the rule firmly for the Claude API deployment, and she should confirm it for the specific cloud platform before the note promises the same there.